`display_name` is a read-only String under `items.group.model_group` in the Anthropic Terraform provider's `anthropic_workspace_rate_limits` data source. It holds the human-readable name of the model group, for example `Claude Sonnet 4.x`. The value is for display only and may change. It sits beside `id`, the opaque group identifier, which never changes.